The settings for Claude at a wholesale distributor have not changed since launch, and the admin's slide for leadership shows only logins and hours saved. Claude Academy's rollout playbook lists both habits as pitfalls.

Configuration should not be treated as permanent. The admin plans to revisit connectors (Claude's access to team tools) and the governance posture (how freely skills and plugins are shared) using usage evidence. A working proof point de-risks the next approval better than another security review does.

Measuring only time saved or login counts is the other trap. The admin considers what ROI on Claude means for this particular business, then defines outcome-based measures, including net new work completed and qualitative feedback on use cases. These come in addition to productivity measurement and do not replace it.